**How to use a simulator in Claude Code Desktop without giving Claude access**

Access to a simulated iPhone or iPad lets Claude receive screenshots of it along with app debugging data, such as the text of the elements on screen. Those screenshots are sent to Anthropic and kept under your normal conversation retention settings, so don't sign in to real accounts on a device Claude uses. You can also attach a device for your own taps only.

These steps use the iOS Simulator pane, which is in public beta in Claude Code Desktop on macOS for Pro, Max, Ultra, Team, and Enterprise plans. It's unavailable with third-party providers and in Enterprise organizations that have a HIPAA configuration enabled.

1. Click **Attach simulator** in the simulator pane. A permission screen opens.
2. Decline according to the button shown:
   - With an **Always allow** button, click **Cancel** beside it.
   - With a **Continue** button, click it, then click **Cancel** in the dialog that follows.
3. Tap and swipe on the device. It attaches and responds to your input, and Claude's access stays off at least until you restart the desktop app.
4. When you want Claude's help on that device, click **Let Claude use it** in the pane to grant access.

Check the session's permission mode, the setting that governs which actions need your approval, before you restart. In Bypass permissions mode, Claude might control a simulator and take screenshots of it without asking first, and that includes a device you declined earlier once the desktop app has restarted. Switching to a mode such as **Manual** makes Claude ask before it uses any simulator you haven't explicitly allowed.